**Case study: one dashboard artifact, seen through its activity records**

Tomás builds a sales dashboard as an artifact, and his colleagues work with it over a week. The Compliance API feed (GET `/v1/compliance/activities`) reflects each step as follows.

On Monday the dashboard comes into being, which the feed logs as `claude_artifact_created`. Tomás also makes a folder for the team's artifacts, logged as `claude_artifact_folder_created`.

On Tuesday he turns on Live sharing for one of his connectors on the dashboard, producing `claude_artifact_connector_share_created`. The connector calls that he approved now run with his access when others view the dashboard, within what the organization's sharing settings allow, and their results can be saved in the artifact.

Wednesday brings feedback on the published dashboard. Mei adds a comment and Tomás later resolves the thread. Both actions use the type `claude_artifact_commented`, each with the acting user as actor, and deleting a thread would use it too. Neither record contains Mei's words, which are stored with the artifact. A view of the comments shows up as `claude_artifact_comments_viewed`.

On Thursday Mei wants her own version. She can view the dashboard, so she copies it into a new artifact that she owns. `claude_artifact_duplicated` lists her as actor, and Tomás's dashboard is left unmodified. Another colleague's attempt to access the dashboard fails, and the feed shows `claude_artifact_access_failed`.

By Friday the dashboard sits in the team folder, and Tomás moves that folder into an archive folder. The feed has `claude_artifact_folder_moved` for the folder. The dashboard and any subfolders move along with it, without move records of their own.